**Claude Code won't launch after a policy edit**

On Monday morning, Priya, who runs IT for a logistics startup, hand-edited the policy file she pushes to developer laptops. By lunch, three engineers reported that Claude Code would not open at all and printed an error pointing at a file.

That behavior is how Claude Code responds to a broken `managed-settings.json`, the managed settings file that an administrator places at the platform's system path to set organization policy, including which plugins get installed and allowed. If the file isn't valid JSON, Claude Code refuses to start, and the error it prints names the file.

Priya's fix is to open the file named in the error, find the JSON syntax mistake, correct it, and redeploy. A refusal to start points at a parse failure. A file that parses but holds one invalid entry behaves differently and keeps the rest of its policy.